**`delivery_health.traces` on beta telemetry destinations (PHP)**

`delivery_health.traces` is where `last_error`, `last_error_at` and `last_success_at` of a beta telemetry destination are read since version 1.22.0 of the Anthropic PHP SDK (2026-12-16). Before that release they were read directly under `delivery_health`.

```text
before: delivery_health.last_error
after:  delivery_health.traces.last_error
```

The same release changed the API's response to deleting a beta telemetry destination, which has `telemetry_destination_id` instead of `id`.